With an API key stored in the `ANTHROPIC_API_KEY` environment variable, a Java program can get a configured Claude API client without passing the key as an argument. In the Anthropic SDK for Java, the method that configures a client from that variable is `fromEnv()`, called on the class `AnthropicOkHttpClient`:

```java
// Configures using the `ANTHROPIC_API_KEY` environment variable
AnthropicClient client = AnthropicOkHttpClient.fromEnv();
```

The resulting `AnthropicClient` is then used to send message requests.